**Channel, DM or group DM in Claude Tag**

Claude Tag, Claude working in a Slack workspace, can be reached in three kinds of conversation, and the one you pick decides whose tools Claude uses and who sees the result.

- A channel is for shared team work.
- A one-to-one DM with Claude is for personal tasks.
- A group DM is for work shared among a few people when you don't want to create a channel.

Match the location to the task before you send the request.